A procurement lead's analysts spend so many hours reading supplier contracts that the meeting to choose a supplier is always rushed. When she asks for time to build and test a summarization workflow on Claude, her director wants to know what all the prompt writing and evaluation will buy.

The Claude Cookbook guide "Summarization with Claude" (August 2024) gives the answer she needs. The benefit of a methodical approach is Claude's speed and efficiency at condensing documents, which frees people to spend their time on the real decision making. The methodical part means clear prompts, examples, strategies suited to the documents, and regular evaluation and refinement. She can tell the director that Claude takes on the lengthy condensing while the analysts use the recovered hours to weigh the suppliers. The comparison to make is with how well the analysts could summarize themselves, not with 100% accuracy.